**`create_enrollment_url` in the Anthropic Rust SDK**

`create_enrollment_url` is a method on the beta user profiles client of the Anthropic Rust SDK, `client.beta().user_profiles()`. It takes `UserProfileCreateEnrollmentUrlParams` and creates an enrollment URL for one user profile by sending `POST /v1/user_profiles/{user_profile_id}/enrollment_url`. Awaiting the call returns `BetaUserProfileEnrollmentUrl`, a type of its own and distinct from the `BetaUserProfile` that `create`, `retrieve` and `update` return.

```rust
// params: UserProfileCreateEnrollmentUrlParams
client.beta().user_profiles().create_enrollment_url(params).await
// returns BetaUserProfileEnrollmentUrl
```